`inferenceAnthropicGoogleCloudProjectId` belongs to the Claude Models on Google Cloud (Anthropic managed) keys in the managed configuration of Claude Desktop on 3P (third-party). Its name in the app is "Google Cloud project ID". The value is a string that identifies the Google Cloud project subscribed to the service, and the key is available since version 19.9903.0. It is labeled "Consent required": by default, a value sent by a bootstrap server takes effect only once the user approves it, unless machine-scoped device management set that server's address.